`server/discover` is the request that a Model Context Protocol (MCP) client uses as a compatibility probe on the stdio transport, where the client launches the server as a subprocess. Under specification 2026-07-28, a client that supports both modern versions (which carry metadata in every request) and a legacy version (which requires an `initialize` handshake) SHOULD send `server/discover` before any other request. The server's reply, or its silence, tells the client which kind of server it has launched.